**Why the SSH account's permissions matter for what Claude runs**

A `sudo` rule or other right granted to the account that connects over SSH is worth reviewing before a Linux or macOS host is used for remote Code work in Claude Desktop on third-party (3P). In an SSH remote session, available from version 1.40609.0, the Claude Code engine is not the only process under that account. Anything the engine launches on the host as a shell command or an MCP (Model Context Protocol) server also begins as the SSH user.